Lucía is writing a small script to display the results of skill comparisons on a dashboard. She needs to know the file format and the top-level fields of the explanation that comes after each test.

The skill-creator plugin's Post-hoc Analyzer agent saves its analysis as a JSON file with six top-level keys:

- `comparison_summary`: an object describing the matchup
- `winner_strengths`: an array of strings
- `loser_weaknesses`: an array of strings
- `instruction_following`: an object with an entry for each side
- `improvement_suggestions`: an array of objects
- `transcript_insights`: an object describing how each run executed

The file is written to the location given in the agent's `output_path` parameter, so Lucía's script should read it from there and look up those six names.